Money and scope can keep a latency lever from running in a measured search that weighs many changes to a Claude API workload. If the lever's price exceeds the cost limit per task, the options table shows that price, and adds that no extra cost was agreed whenever the limit was the default and not named by the user; this reason is worded "above your cost limit". Related reasons are "out of budget", "not asked for" and "needs an eval". All four explain the status "not tried".